**Questions and answers: the Two Nested Loops in "AI Fluency for creative work"**

*What does the AI Fluency Framework mean by fluency?*
In the Claude Academy course "AI Fluency for creative work", AI fluency is the ability to interact with AI systems in ways that are effective, efficient, ethical, and safe. The framework divides that ability into four interconnected competencies: Delegation, Description, Discernment, and Diligence.

*How do the four competencies fit together?*
They pair off into the Two Nested Loops. Description and Discernment make up the inner loop, while Delegation and Diligence make up the outer loop.

*What does a creator do in the inner loop?*
The course turns this loop on the creator's own practice. Learners articulate what they do, how they do it, and how they work. That articulation then becomes a set of explicit standards against which work can be evaluated.

*And in the outer loop?*
Here the analysis is pointed at an actual decision. The Delegation-Diligence loop breaks down when and how to apply AI to creative work.

*Which parts make up Delegation?*
There are three: Problem Awareness, Platform Awareness, and Task Delegation. Learners apply them to a real project.

*Does the outer loop always end with handing a task to AI?*
No. This part of the course names the common pitfalls that come with AI use in creative practice, and it builds the ability to recognize when to step back and not delegate.

*Which loop answers "does this draft meet my standards?", and which answers "should AI be involved in this piece?"*
The first question belongs to the inner loop of Description and Discernment, since that loop produces the standards. The second belongs to the outer Delegation-Diligence loop.